**What do people at Millennium actually do with Claude Code? Is it just the engineers?**

Anthropic's August 2026 article lists three uses: Millennium employees use Claude Code to write software, build products, and improve workflows. That use is not confined to engineering. It includes many of the alternative investment firm's 340+ investment teams. Anthropic says "many of" those teams, not all of them, and it also describes Millennium as an early adopter of Claude and Claude Code.